`claude-lock.json` is the lockfile in which `ant apply` records the IDs of the Claude API resources it created. A CI job should commit the updated file to the default branch as its last step, including when the apply failed partway, because a partial apply still records what it created. On GitHub Actions, the commit step carries `if: always()`:

```yaml
- name: Commit the lockfile
  if: always() # a partial apply still records what it created
```